# Code review: a Go cleanup job moving to Anthropic Go SDK 1.68.0

The pull request upgrades a job that lists files and removes old Skills through the beta services of the Anthropic Go SDK, `client.Beta.Files` and `client.Beta.Skills`. Here `page` is the result of `client.Beta.Files.List()` and `skill` is a Skill object.

```go
if page.HasMore {
    log.Println("more files after", page.LastID)
}
log.Println("removing", skill.DisplayTitle, skill.LatestVersion)
```

**Comment 1, pagination.** `HasMore` and `LastID` belonged to `pagination.Page[BetaFileMetadata]`, as did `FirstID`. Release 1.68.0 (2026-08-27) changed `List()` to return `pagination.PageCursor[BetaFileMetadata]`, which has `Data` and `NextPage`. On the request side, `BetaFileListParams` took `Page` and `IDs` in place of `BeforeID` and `AfterID`. If the job moves to `ListAutoPaging()`, its return type became `pagination.PageCursorAutoPager[BetaFileMetadata]`.

**Comment 2, field names.** Please write `skill.DisplayName` and `skill.LatestVersionID`. Any place that fills `BetaSkillNewParams` needs `DisplayName` too. Stored version references should hold the `skver_…` `ID` of a `BetaSkillVersion`, since the Unix-timestamp `Version` field was dropped.

**Comment 3, blocking.** The job counts on `client.Beta.Skills.Delete()` refusing a Skill that still has versions. As of 1.68.0 the call removed the Skill and all of its versions, and returned `BetaDeletedSkill` where it used to return `BetaSkillDeleteResponse`. Add an explicit check before deleting.

**Comment 4, the raw HTTP helper.** The SDK's beta services stopped sending the `files-api-2025-04-14` and `skills-2025-10-02` headers in 1.68.0 and began returning the shapes of `client.Files` and `client.Skills` under `Beta`-prefixed type names. The helper still sends those headers itself, and such requests keep receiving the beta shapes, so the two code paths now parse different responses.